The listener of Claude Code's self-hosted Agent Proxy needs TLS, with one exception: a listener on a loopback IP address. Its default address, `:8080` (the default of `SELF_HOSTED_AGENT_PROXY_LISTEN_ADDR`), names no host and therefore listens on every interface. The exception doesn't cover that address, so a proxy left with the defaults alone doesn't start. To keep `:8080`, set up TLS, either at the listener or through a TLS terminator in front of the proxy.